**We want to know which workspace and which API key drive our Claude bill. Do we have to log every request ourselves?**

No. Anthropic's Usage and Cost Analytics API, which is in beta, already holds your organization's history and can break it down for you. It has two endpoints:

- `GET /v1/organizations/analytics/usage` returns token counts and request counts.
- `GET /v1/organizations/analytics/cost` returns cost in USD.

Both slice the history by dimensions such as `model`, `workspace_id`, `api_key_id`, `service_tier`, `product` and `actor`. For your question, group by `workspace_id` and `api_key_id`. Use `/cost` to see the dollars and `/usage` to see the traffic behind them. The API serves Claude Console and Claude Enterprise organizations alike, but on Claude Enterprise a filter on `api_key_id`, `workspace_id` or `service_tier` matches nothing.